**Q: I'd rather return structured output than rely on exit codes. Is there a JSON way to refuse a task's completion in Claude Code?**

Yes. A `TaskCompleted` hook, which Claude Code runs when a task is being marked as completed, can return a block decision with a `reason`:

```json
{"decision": "block", "reason": "Lint checks are still failing"}
```

The task stays open, Claude receives the text in `reason`, and Claude keeps working. Write `reason` so that it says what remains to be fixed, because that string is what Claude gets. This is the JSON alternative to exiting with code 2, where the task isn't marked as completed and the stderr message goes back to the model instead.